**Printing a log of everything that happened in a session**

While debugging a Claude Managed Agents session, a line per event showing its type and ID gives a quick timeline. The Go code needs no paging logic, since the SDK offers an iterator that requests more pages on its own. Check the iterator's `Err()` after the loop, because failures are reported there. The iterator comes from the beta method `client.Beta.Sessions.Events.ListAutoPaging`.

```go
events := client.Beta.Sessions.Events.ListAutoPaging(ctx, session.ID, anthropic.BetaSessionEventListParams{})
for events.Next() {
    e := events.Current()
    fmt.Printf("%s: %s\n", e.Type, e.ID)
}
if err := events.Err(); err != nil {
    panic(err)
}
```